**Q: My long sessions in the computer-use-best-practices demo pile up a lot of tokens. I figured the Python loop writes its own summary of old turns locally, whichever model I pick. Is that how it works?**

No, on both counts. In the computer-use-best-practices demo from anthropics/claude-quickstarts, the summarizing happens on the server. The `enable_autocompaction` setting, `true` by default, uses the server-side `compact_20260112` feature. Once input tokens cross the threshold in `autocompaction_trigger_tokens`, the server summarizes the older context. It also doesn't apply to every model: the demo uses it only on supported models, which the README lists as Sonnet and Opus. Server-side autocompaction is described as a first-party-only beta feature, so it has to be set to `False` when `provider` is `"vertex"` or `"bedrock"`.